While reading application logs, a support engineer named Kwabena finds two long identifiers side by side and cannot tell which belongs to the vault and which to the credential inside it. He needs them in the right order to make a lookup.

The example response of the Claude API's beta Retrieve a Credential endpoint offers a guide. There, the credential's `id` starts with `vcrd_`, the `vault_id` starts with `vlt_`, and the object's `type` is `"vault_credential"`:

```json
{
  "id": "vcrd_011CZkZEMt8gZan2iYPQfSkw",
  "type": "vault_credential",
  "vault_id": "vlt_011CZkZDLs7fYzm1hXNPeRjv"
}
```

This excerpt shows three of the example's fields. Following that pattern, Kwabena puts the `vlt_` value in the first slot of `GET /v1/vaults/{vault_id}/credentials/{credential_id}` and the `vcrd_` value in the second.